**Q: In a sequential agent pipeline, every branch has to be hard-coded logic, doesn't it? I figured a model can't pick the next step.**

A: A model can pick it. According to Anthropic's "Building Effective AI Agents" guide, sequential workflows can use either of two mechanisms. One is software-defined decision points, such as conditional logic based on task outcomes or system state changes. The other is AI-driven routing, where models decide the application's control flow from intermediate results and contextual factors. The guide describes a hybrid of the two as giving the reliability of predetermined paths together with the flexibility to adapt based on content analysis or dynamic conditions.